`slack` is a read-only attribute of the `anthropic_beta_claude_tag_slack_workspace` resource in the Anthropic Terraform provider. It contains `workspace_id`, a String holding Slack's own identifier for the workspace. That identifier starts with `T`, as in `T0123ABCD`. It is separate from the resource's required `id`, which starts with `slws_`.